A sneaker-resale marketplace shelved a loyalty-program idea, and the developer who cleared its Slack channel from Claude is filling in a closing checklist. One box reads "nothing left over." She isn't sure she can tick it.

She can't, because Claude Tag channel removal doesn't guarantee that all related data is erased. These items are among those that can remain:

- files on the company's self-hosted runners
- workspace notes that Claude saved from the channel
- some sessions that were restarted or expired, with their transcripts
- artifacts that a person now owns, or that were published before the channel got its current ID

This holds whether an organization owner removes the channel in claude.ai or code does it through the Claude Tag API (beta, Claude Enterprise organizations only). The Claude Tag topic "Delete data or request deletion" describes other ways to delete data.